Kenji, a technical writer learning to code, wants a chatbot that can look inside a planning document and then change it, so that he no longer pastes text in and copies revisions back by hand. He is looking for a small worked example of giving Claude that ability.

The CLI chatbot project in the Claude Academy course "Claude with Amazon Bedrock" builds this with the Model Context Protocol (MCP). In the project, the MCP server is the component that provides tools for document operations, and it implements two core tools:

1. A tool to read document contents.
2. A tool to update document contents.

Together these give Claude document reading and editing capabilities. Kenji should keep in mind that the project works on fake documents stored in memory rather than on disk, so it is a learning exercise and not an editor for his own files.